# Two gates on every destination: handler and network

When Claude uses the browser use tool (`browser_toolset_20260801`), your environment hosts the browser, and an executor, your own code, carries out each call. The Claude API applies no filter to the URLs Claude opens, so it has no way to reject one for you. Control over destinations rests on two gates that you build.

The first gate is the handler for the `navigate` member. It begins by recognizing three values that aren't addresses at all: `"back"`, `"forward"`, and `"reload"` move through history. A value with no scheme, such as `example.org/help`, is read as `https://`. The handler then hands the URL to a URL parser and inspects the scheme it reports, because a string prefix is not the right way to make this check. Only `http` and `https` go through. Schemes such as `data:`, `chrome:`, `file:`, and `javascript:` are answered with an error result.

The second gate sits at the network layer, where a domain allowlist restricts the hosts the browser can reach. Loopback, link-local, and private ranges are blocked there too, except when the task needs them.

Redirects tie the gates together. A request for an approved host can end on a different one, so the `navigate` handler re-checks the host against the allowlist after redirects.

Traffic that passes both gates leaves from your infrastructure: the sites Claude visits see the network identity of your executor.